**Test plan: using a batch to find edited histories in stored Claude conversations**

*Goal.* We store multi-turn conversations with `claude-opus-5-6` and want to learn which of them our own code altered. With preserved thinking, a thinking block fails the prefix check when content before it changed after Claude produced it, so failed checks point to the altered conversations.

*Rejected: comparing token counts.* On the Claude API, token counting omits dropped thinking blocks from its total, so an altered conversation can count lower. That is a weak signal, because the response has no `input_transformations`, the array in which Messages responses report dropped blocks. We would see a number and no record of which blocks were excluded from it.

*Rejected: a batch with default settings.* When a Message Batches item doesn't set `prefix_mismatch_behavior`, the API drops the blocks that fail, or, on some models, can let them through. Neither outcome marks the item as a failure.

*Chosen: a batch with `"error"`.* The setting belongs to the beta named `thinking-binding-controls-2026-08-01`. In a batch, each item carries its own `block_binding`, nested under `thinking` in that item's `params`. The relevant fragment of one item is:

```json
{
  "params": {
    "thinking": {
      "type": "adaptive",
      "block_binding": {"prefix_mismatch_behavior": "error"}
    }
  }
}
```

*Procedure.*

1. Build one item per stored conversation and add the fragment above to every item.
2. Include a control: a conversation that holds a thinking block and to which we add a `system` prompt on purpose. With adaptive thinking, Claude Opus 5.6 can skip thinking on an easy prompt, so confirm the block is there.
3. Expect the control to resolve as `errored`, which is the result for an `"error"` item whose block fails the prefix check.
4. Inspect each other `errored` item and compare its history with what was originally sent.